**Q: I squash every screenshot to a fixed square size before sending it to Claude. Could that be why computer use clicks land just beside small checkboxes?**

It could. Distorted aspect ratio is one of three usual causes when a click reaches the right area but misses the target. The other two are a very small target, which a checkbox may well be, and detail lost when a 4K or larger capture is downscaled.

Start by preserving the aspect ratio when you resize. Next, implement the `zoom` member of the computer use toolset and leave it enabled, so Claude can inspect the region at full resolution. If your source display is very high resolution, capture at a lower DPI or crop the screenshot to the part of the screen that matters.